The auto-updater skill is part of Legal Builder Hub, the Claude marketplace plugin that finds, evaluates and installs community legal skills. It checks the community skills already installed to see whether updates exist. Before an update is applied, auto-updater shows a diff of the changes and requires the user's explicit approval. It is meant for requests such as "check for updates" or "update my skills".